**Our service runs Claude on several platforms, and I'd love one preprocessing rule that never trips the many-image size check. Is there a safe number?**

There are two safe options, and either is enough on all platforms. The first is to resize every image so that neither its width nor its height exceeds 3,000 px. The second is to keep each request to 20 or fewer image and document blocks combined.

The check exists because an API request with more than 20 images is held to a stricter per-image dimension limit. Count document blocks in the second option, since PDFs add to the total on Amazon Bedrock and on Claude Models on Google Cloud (Google managed). Resent history and `tool_result` screenshots add to it as well.